**Remove Workspace From Service Account (Claude API, beta organization API)**

Remove Workspace From Service Account is an endpoint of the Claude API's beta organization API that takes a service account out of a workspace. It uses the DELETE method, with the service account's ID first in the path and the workspace's ID second:

```
DELETE /v1/organizations/service_accounts/{service_account_id}/workspaces/{workspace_id}
```

The call needs an OAuth access token with the `org:admin` scope, and Admin API keys are not accepted. One exception applies to the removal itself: a request against the implicit default-workspace membership returns 200 but leaves that membership in place.